A school-lunch ordering service has replaced its old menu-import helper with a newer Claude agent. So far the developer has marked the old one as retired with a comment in a config file, and she wants to retire it on the platform itself and record when that happened.

Claude Managed Agents offers archiving for this. Agents are persistent objects referenced by ID, and in the PHP SDK (under the `beta` namespace) the archive call needs that ID and nothing else:

```php
$archived = $client->beta->agents->archive($agent->id);
echo "Archived at: {$archived->archivedAt->format(DateTimeInterface::ATOM)}\n";
```

No version argument is passed, unlike `$client->beta->agents->update()`, which is given `version:` as well. The returned object carries the time of archiving in `$archived->archivedAt`, ready to be written to the service's own records.